Start a new organization if your company has both Legacy Zero Data Retention (ZDR) and a Business Associate Agreement (BAA) with Anthropic, and don't declare the existing one free of protected health information (PHI) in the Verification Portal or to your account team. The BAA gives no way around the access rule on Claude Platform, where organizations that process PHI don't get access by accepting the terms. These rules belong to Enterprise Frontier Safeguards (EFS), which is in beta.